**`setup_template_version` comes back null on my Google Cloud storage in `anthropic_beta_external_storage`. I'm guessing that's expected, since it isn't an S3 bucket?**

Yes, that's expected. In the Anthropic Terraform provider, `setup_template_version` is a read-only attribute of `anthropic_beta_external_storage` that records the version of Anthropic's setup template whose IAM role names the storage was found to use when it was activated. When no version was recorded, the value is null. Storage that is not on S3 is one such case, and storage that has not yet been activated is another. A null value on a Google Cloud Storage bucket therefore fits the attribute's definition.